**Roster or dynamic workflows: do I have to pick one per agent in Claude Managed Agents?**

You can have both. A roster of agents and dynamic workflows (many agents run in phases as a background workflow run) can share one `multiagent` configuration of type `multiagent_20261001`. In outline, with the `subagents` contents left out, the combined setting on the agent looks like this:

```
multiagent: {
  type: "multiagent_20261001",
  subagents: {...},
  workflows: {type: "enabled"}
}
```

There is no need to maintain one agent for the roster and a second agent for workflows. On the workflow side, also give the agent a system-prompt line that says when it should start a workflow run.